**Q: Do the document and my question have to be sent as two separate messages to get citations?**

No. With the Claude API, one user message can hold both: its `content` list carries the document block first and the question as a `text` block after it. Here it is with the Anthropic Python SDK and `claude-sonnet-5-5`, the model that the Claude Cookbook citations notebook uses:

```python
import os
import anthropic

client = anthropic.Anthropic(api_key=os.environ.get("ANTHROPIC_API_KEY"))
MODEL = "claude-sonnet-5-5"

document = {
    "type": "document",
    "source": {"type": "text", "media_type": "text/plain", "data": "Points expire 12 months after they are earned."},
    "title": "Loyalty Program Details",
    "citations": {"enabled": True},
}
QUESTION = "When do points expire?"

response = client.messages.create(
    model=MODEL,
    max_tokens=2048,
    messages=[{"role": "user", "content": [document, {"type": "text", "text": QUESTION}]}],
)
```

The `"citations": {"enabled": True}` setting on the document block is what enables cited answers for that document.